**Before and after: rewriting a weak weather tool for the Claude API**

Here is a first draft of a user-defined tool, a function that a developer describes so Claude can call it:

```json
{
  "name": "lookup",
  "description": "Weather",
  "input_schema": {
    "type": "object",
    "properties": {
      "location": {"type": "string"},
      "unit": {"type": "string"}
    },
    "required": ["location", "unit"]
  }
}
```

All three mandatory parts are present: `name`, `description` and an `input_schema` in JSON Schema. Each one still needs work. The revision:

```json
{
  "name": "get_weather",
  "description": "Get current weather for a location. Call this when the user asks about current weather conditions.",
  "input_schema": {
    "type": "object",
    "properties": {
      "location": {
        "type": "string",
        "description": "City and state, e.g., San Francisco, CA"
      },
      "unit": {
        "type": "string",
        "enum": ["celsius", "fahrenheit"],
        "description": "Temperature unit"
      }
    },
    "required": ["location"]
  }
}
```

`lookup` became `get_weather`, a name that says what the tool returns. Both properties gained descriptions. Since `unit` has only two legal values, `enum` now lists them. It also left the `required` array: a forecast cannot be fetched without a place, but the unit can fall back to a default, and `required` is for parameters that are truly needed.

The description changed most. Claude reads it to decide whether to use the tool, so it should be detailed and should prescribe when to call, in addition to what the tool does. The second sentence is such a trigger condition, modeled on wording like "Call this when the user asks about current prices or recent events". Recent Claude Opus models are more conservative about reaching for tools, and on them a trigger condition measurably raises the should-call rate, the rate at which the tool is called when it ought to be.